A `file_id` is the identifier by which a Claude API message request refers to a file stored in the Files API. In the Go SDK, it is the `ID` field of the metadata returned by `client.Files.Upload`:

```go
meta, err := client.Files.Upload(ctx, anthropic.FileUploadParams{
    File: anthropic.File(f, "upload_me.txt", "text/plain"),
})
// meta.ID is the file_id to reference in subsequent message requests
```

This form of the call needs SDK 1.65.0 or later and no beta header. If the file was given an expiry and has expired, a message that references it fails.